For a charity auction's settlement tool, Claude writes code that loops over winning bids and asks the organizer's donor-lookup function for details. The developer answers one lookup and expects the final tally, but another lookup request arrives instead.

This is programmatic tool calling on the Claude API, where code running in the `code_execution` tool calls the developer's client tools and pauses for their results. The `code_execution` block's own result block arrives only once the code completes, which can take more than one round of tool results.

Each follow-up request needs two parts. The first is the usual user message containing only `tool_result` blocks, one per `tool_use` block in the response. The second is the `id` from the response's `container` field. The settlement tool should keep answering lookups this way until the `code_execution` result block appears.